Writing your own loop around a computer toolset, in place of the Anthropic Python SDK's tool runner, takes three steps. First, put your driver instance (`desktop`, built from a `BetaAbstractComputerToolset20260801` subclass) in the `tools` of `client.beta.messages.create()`. Second, select the computer calls from the reply, `message`, by comparing toolset names:

```py
uses = [b for b in message.content if b.type == "tool_use" and b.toolset_name == desktop.toolset_name]
```

Third, answer the calls in order, and stop executing the turn's computer actions as soon as one result carries `is_error`, which is how a refusal or failure is reported. The method that produces each answer is `desktop.tool_result(tool_use)`.